Four checks decide whether a manual view by an Anthropic reviewer gets recorded. Was the data prompt or response content sent through Claude Code sessions or the Claude Messages API? Is the API or feature one that zero data retention (ZDR) covers? Does the Surface eligibility table list the product or platform as covered? Is the data clear of every exclusion, such as partner-operated platforms? Data that passes all four is what Access Transparency calls covered content.